**Stream dropped in the middle of a thread turn**

*Connection died mid-stream on a Claude message thread continue request. Retry or start over?*

Retry first. On message threads (beta header `message-threads-2026-08-12`), when a continue request's stream ends before `message_stop`, resend that identical request. The API may reject it with `thread_already_continued` or `thread_continue_in_flight`, because the server could have saved the response already or still be generating it. On either error, replay: send your full conversation in a new create request. Replaying your exact copy is safe.

Two caveats apply. The SDK thread helper does not retry the continue request after a dropped stream. And if the request used a strict tool or a JSON output format, don't continue the thread: start a new one that leaves out the response and ends with your last message.